**Worked example: a summarizer agent, from Markdown file to first run**

Priya maintains a repository and wants a Claude Managed Agents agent that writes short summaries. Her `ant` CLI, the command-line tool for the Claude API, is at version 1.30.0 or later, which `ant apply` requires. She saves this file as `agents/summarizer.md`:

```markdown
---
name: Summarizer
model: claude-opus-5-6
---

You are a helpful assistant that writes concise summaries.
```

The frontmatter is the agent's configuration, and the body becomes its system prompt. From the repository root she runs:

```bash
ant apply agents/summarizer.md
```

The command prints a plan with one resource to create. Priya answers `y`, and the output reports the new agent as `agent_011CYm1BLqPXpQRk5khsSXrs`. She commits `claude-lock.json`, the lockfile that records this ID, so that the next run updates the same agent rather than creating another one.

The agent now exists as an API resource. To put it to work, Priya starts a Managed Agents session, which is how an applied agent gets run. She has two ways to start it: the `ant` CLI, or a Claude SDK called from application code. For a first trial she stays in the terminal and uses the CLI. Her team's web service can later start sessions for the same agent through an SDK.

Once the steps are familiar, Priya no longer wants to type them by hand. The `ant` CLI supports scripting and automation patterns, and Claude Code can use it as well, so the routine can move into a script or be handed to Claude Code. One condition carries over to any unattended run: with no terminal available, `ant apply` prints the plan and stops unless `--yes` is given.